To report unacceptable behavior in the anthropics/anthropic-sdk-rust project on GitHub, a person contacts opensource@anthropic.com. This route is open both to those who experience the behavior and to those who witness it. The instruction comes from the "Reporting" part of the Anthropic SDK for Rust Code of Conduct, which says that every report will get a prompt and confidential review.